The Genius Council plugin, made by Lex from SigmaStudioz and listed in the Claude marketplace, ships with exactly one component: a skill called `genius-council`. That skill's described job is to weigh a real decision through ten named problem-solving habits at once. The plugin's "What's included" list shows no other item alongside it.